Dana leads a small backend team whose application keeps its data in MongoDB. She wants Claude to work with those databases, and she would rather install something presented as official than assemble a setup on her own. Her question is whether such an add-on exists and what it is made of.

The Claude plugin marketplace on claude.com has a listing named MongoDB that answers her. The listing describes it as the "Official Claude plugin for MongoDB (MCP Server + Skills)." The parenthesis names the two parts: the plugin combines an MCP Server with Skills, so one package brings Dana's team both. The word "official" is the listing's own description of the plugin. She can find the page at https://claude.com/marketplace/plugins/mongodb.